Two request conventions apply to the Claude Enterprise Analytics API: the `anthropic-version` header and bracket notation. The header must be sent on every request. Bracket notation governs list parameters, meaning parameters that take several values: the name ends in `[]` and is repeated once for each value. This query string passes two values, `chat` and `claude_code`, to `products[]`:

```
products[]=chat&products[]=claude_code
```